# Troubleshooting: Claude Code Ignores `CLAUDE_CODE_PROJECT_DIR_NAME`

**Symptom.** You set `CLAUDE_CODE_PROJECT_DIR_NAME` to choose the directory that holds session transcripts and auto memory, yet Claude Code uses the derived name. The derived name is your working directory path with non-alphanumeric characters turned into `-`. It fills the `<project>` slot in the default location, `~/.claude/projects/<project>/<session-id>.jsonl`. A name ending in a hash is also derived: converted names over 200 characters are truncated to 200 and get a hash of the full path appended.

**Check the version.** The variable requires Claude Code v2.1.234 or later.

**Check `CLAUDE_CONFIG_DIR`.** Without it, the name is ignored on purpose. A fixed name stays the same across working directories, so under the default `~/.claude` it would pour every project's transcripts and auto memory into a single directory.

**Check the value.** Only 1-64 letters, digits, hyphens, or underscores are accepted, and a Windows device name such as `con` is not. Any other value is ignored in favor of the derived name.

**Check where it is set.** Claude Code reads the variable once, at startup, from the shell environment that launches `claude`. An `env` block in a settings file cannot set it.

**Check every launch.** Starting Claude Code with the same `CLAUDE_CONFIG_DIR` but without the name sends reads and writes back to the derived directory. Pass an identical value each time.

**Finding the sessions again.** In the session picker, which `claude --resume` opens, `Ctrl+A` lists the interactive sessions kept under your chosen name. `claude --resume <session-id>` resumes a session stored under either name.